The Zoho Sign MCP connector, an electronic signature connector in the Claude marketplace, is described in its listing as supporting four kinds of action on three kinds of object. The actions are creating, sending, tracking and managing. The objects they apply to are signature requests, documents and templates. An AI assistant carries out these actions when given instructions in natural language.